A Team or Enterprise organization that wants "Manually approve" to remain the default in Claude Cowork has one switch to flip. Doing so won't change scheduled tasks, won't replace a mode that a user has already chosen, and still leaves members free to change modes during any session. To keep the manual default, open **Organization settings > Capabilities** and turn off **Start new tasks in "Automatically approve" mode**.